**Q: I saw the Patrick J. McGovern Foundation listed as a Claude customer. Who are they, and what did they build?**

The Patrick J. McGovern Foundation (PJMF) is a global philanthropy focused on AI and data for good. Anthropic's customer case study lists it as a small organization located in North America, with Claude Enterprise as the product it uses. The case study is about Grant Guardian, a tool that PJMF built and that runs on Claude. Grant Guardian addresses financial due diligence, the review of a nonprofit's finances that a grant maker carries out before awarding a grant. Its purpose is to turn that review from inconsistent manual work into standardized analysis.